For two weeks, the dashboard at a warehouse-scheduling software vendor has shown one customer stuck in a waiting state, with its storage option never switching on. The vendor builds on Claude Platform and now offers Enterprise Frontier Safeguards (EFS) to its customers.

The timing of the mark is the thing to check. Marking records a customer as eligible. If the vendor marked this customer while its organization had only the zero data retention (ZDR) terms, that mark leaves the `storage` feature set to `inactive`, and the customer's status can stay `pending`. `storage` is one of the features that a customer's approval covers.

When the mark wasn't made under ZDR-only terms, the cause lies elsewhere, and the vendor should ask its Anthropic account team. A platform without an account team contacts the Anthropic sales team at https://claude.com/contact-sales.